An environment variable credential is a secret stored in a Claude Managed Agents (beta) vault. Sandbox code sees a placeholder, and Managed Agents swaps in the real value only in outgoing HTTPS requests to hosts the credential allows. This credential type has a deployment restriction: it is not available with self-hosted sandboxes, where the agent's tools run on infrastructure you control. Check for a dependency on it before choosing a self-hosted sandbox over a cloud environment.